Hana writes grant proposals for an animal shelter. She had already paid for extra usage on her Claude Pro plan, yet one afternoon the notice that she was approaching her usage limit stayed on screen. She closed her laptop, sure that her purchase had failed.

She could have kept going. Hana had enabled usage credits, which switch a Pro, Max, or Ultra subscriber to pay-as-you-go pricing once an included limit is fully used. At the moment of that switch, the notification about approaching the limit may briefly still show even though she hasn't been cut off. With credits enabled and funds available, she only needs to send her next message. Once that request goes through on usage credits, the notification changes to "Now using credits," and her proposal work continues at standard API rates.